**Proving that the wrong agent and the wrong scope are refused**

Before relying on workload authorization grants (beta) in self-hosted Claude Managed Agents, confirm that two requests are turned away. Keep the MCP entry and vault but swap in an agent the authorization server doesn't know. Next, return to the allowed agent with a test vault whose credential adds nothing except an existing scope forbidden to it. Search the server logs for each session ID. Both need `cause` `grant_refused`, with `answer` `invalid_grant` for the first and `invalid_scope` for the second. The second has one alternative pass: the administrator confirms its token lacked that scope.